**One successful test message to my own inbox proves email works on self-hosted Claude Managed Agents, right?**

It proves part of it. There are two checks, and they answer different questions.

The first is the `check-mail` command, which you run once for each recipient's address, replacing `user@example.com`:

```bash
cma-server check-mail -config /etc/cma-server/config.yaml -to user@example.com
```

Run it inside the server through `docker compose exec` or `kubectl exec`, using that deployment's path to the `cma-server` binary. It tells you whether the SMTP server accepted the test email.

The second confirms that the servers use the settings: search the startup log for `risk detection digest email: on`. With both done, turn on risk detection for your agents.